Mei, a QA engineer, opened her Cowork project and found that the test plans she had added from a GitHub repository were gone. Her organization deploys Claude Desktop with its own model provider and has set up the GitHub connector, and an admin had removed her account's access to the repository by mistake.

Claude Desktop removes a project's GitHub copies in three cases: the user disconnects GitHub, the organization turns it off, or the user's GitHub account can no longer open the repository. Removal happens the next time the project's page is opened or Claude starts work in the project. Mei's copies come back once Claude can open the repository with her account again.

A connection problem is different. If Claude Desktop can't reach GitHub, or its sign-in there has ended, the copies stay.